A developer at a moving company pipes the agent list through a small script whose only job is to throw away most fields, keeping enough to see which model each dispatch agent uses. The `ant` CLI's `--transform` flag does that trimming before anything prints. It takes a GJSON path, an expression that filters or reshapes JSON.

```bash
ant beta:agents list --transform "{id,name,model}" --format jsonl
```

```jsonl
{"id": "agent_011CYixHhtUP...", "name": "Coding Assistant", "model": "claude-opus-5-6"}
```

On a list endpoint, the path is applied to each item in turn and not to the envelope that wraps the items. The expression is therefore written as if looking at one agent, and the output has one three-field line per agent. The exception is `--format raw`, where the transform runs against the pagination envelope.